A support engineer named Tomás maintains a Python chatbot that colleagues point at several different Model Context Protocol (MCP) servers. When someone reports odd behavior, he cannot tell which edition of the protocol their session settled on, or which tools the server offered.

With the MCP Python SDK (2.4.0 or higher), the answer is on the `Client` object. Once `Client` has connected, `client.protocol_version` holds the protocol version that it agreed with the server. The Python "Build an MCP client" tutorial prints that value at startup together with the names of the server's tools, and Tomás can add the same lines right after connecting:

```python
response = await self.client.list_tools()
print(
    f"\nConnected over protocol {self.client.protocol_version} with tools:",
    [tool.name for tool in response.tools],
)
```

That client lists the tools once, at connection time, and does not follow later changes.